**When the agent is done in its git worktree, does the branch get thrown away? What about work that was never committed? TypeScript Agent SDK.**

That depends on the `action` passed to the `ExitWorktree` tool, which leaves the current worktree and returns to the original working directory. The field is required and has two values. With `"keep"`, the worktree and its branch stay on disk. With `"remove"`, both are deleted.

```typescript
type ExitWorktreeInput = {
  action: "keep" | "remove";
  discard_changes?: boolean;
};
```

Unfinished work adds a condition. Removing a worktree that holds uncommitted files or unmerged commits requires `discard_changes` to be `true`, so the input for that case is `{ action: "remove", discard_changes: true }`.